**Do I have to export both metrics and logs from Claude Code? I thought it was all or nothing, and my local gRPC collector only needs one of them.**

You can export either one alone, since each signal has its own exporter variable. For metrics only over OTLP (the OpenTelemetry protocol) with gRPC, set these before running `claude`:

```bash
export CLAUDE_CODE_ENABLE_TELEMETRY=1
export OTEL_METRICS_EXPORTER=otlp
export OTEL_EXPORTER_OTLP_PROTOCOL=grpc
export OTEL_EXPORTER_OTLP_ENDPOINT=http://localhost:4317
```

For events and logs without metrics, swap the second line and keep the rest:

```bash
export CLAUDE_CODE_ENABLE_TELEMETRY=1
export OTEL_LOGS_EXPORTER=otlp
export OTEL_EXPORTER_OTLP_PROTOCOL=grpc
export OTEL_EXPORTER_OTLP_ENDPOINT=http://localhost:4317
```